**ZDR eligibility of structured outputs**

Zero data retention (ZDR) eligibility for Claude structured outputs is qualified, and restrictions apply to Covered Models. Prompts and Claude's outputs are not stored. The JSON schema is the only thing cached, for up to 24 hours since its last use. Strict tool use, enabled with `strict: true` on tools, falls under the same terms because it uses the same grammar pipeline.